**I want one helper that stamps a `status` on every tool result, including in agents that have no slow tools. Do those agents now need the wait tool?**

They don't. On the Claude API, the first `tool_result` of any tool that your application runs can carry `status: "completed"` or `status: "failed"`. Such a call ends with that result, and it doesn't need the wait tool (`wait_20261101`) in `tools`.

The wait tool becomes mandatory once `messages` contain a running result (`status: "running"`) or a late result, meaning one sent afterward for a running call. Your helper should also omit `is_error` whenever it sets `status`, because a block can't have both, and it should give `failed` results non-empty text content.